The `filename` field on a file listed for a Claude Managed Agents (beta) session should be treated as untrusted, so it is not suitable as a local path. The Python pattern below creates one folder per session, saves each downloadable file under its `id`, and uses `filename` only in a printed message. Here `files` is the result of a session-scoped `client.beta.files.list` call.

```python
import os

out_dir = os.path.join("session_files", session.id)
os.makedirs(out_dir, exist_ok=True)

for f in files.data:
    if not f.downloadable:
        continue
    out_path = os.path.join(out_dir, f.id)
    client.beta.files.download(f.id).write_to_file(out_path)
    print(f"Saved {f.filename} to {out_path}")
```